**Glossary for moving Claude API calls out of `limited` sandboxes**

These terms come up when code in a `limited` cloud sandbox of Claude Managed Agents (beta) calls the Claude API, which rejects some of those calls.

**Session's organization.** The organization that runs the session. The Claude Console shows its **Organization ID** at platform.claude.com/settings/organization.

**Key owner.** The organization that a credential belongs to. For most keys, a Claude API call made from outside the sandbox returns the owner's ID in the `anthropic-organization-id` response header.

**Claude Code routine token.** A token sent to a `/v1/claude_code/routines/` URL, owned by the claude.ai organization that owns the routine. Never test it, because a valid request starts a run. To get the ID, switch to that organization and open claude.ai > Settings > Account, or ask the routine's owner.

**Another organization's key.** A key whose owner ID differs from the session organization's ID. Keys from trusted organizations are exempt, except for routine tokens.

**Trusted organization.** An entry on a list, available to eligible organizations, for sandbox code that must use another organization's credentials when the call can't be moved. Its access tokens and API keys then work in your sandboxes as your own do. Malicious sandbox code can send your data to it, so list only organizations that you trust with everything in your sandboxes.

**Custom tool.** The replacement for a call whose result the agent needs mid-session. It is narrow in scope, your application runs it, and your application checks its input.

**Multiagent orchestration.** An optional replacement for calls that hand work between agents. It fits only when the agents can run in the session's organization and can safely share one sandbox, its files and its vault credentials. Failing that, use a custom tool or make the calls from your own machine, CI or servers.